A latency benchmark started from a Claude Code shell can pick up settings that belong to Claude Code and not to the application being measured. The billed requests would then go out under a different credential or to a different address than the application uses. To avoid this, read the application's own configuration or source code and confirm two things for the timing run: the credential variable and the base URL. For an unattended user, the `/claude-api latency-optimize` workflow skips the run if the code doesn't settle them.